Dev, an administrator at an architecture firm, allowed approval-free tasks for a pilot group, yet the pilots report that they cannot use them. He has confirmed that his setting reached their machines.

In Claude Desktop on 3P (third-party mode), `skipApprovalsEnabled` (since version 20.3155.0) allows the "Skip all approvals" mode, in which Claude works in tasks without asking. Two other settings turn that mode off: the `disableBypassPermissionsMode` key, which removes bypass permissions mode from Code sessions and tasks, and a ban on bypass mode in Claude Code's managed settings. Dev checks both places, since either one is enough to explain the report.

When the pilot finishes, he has the opposite need: tasks already open should go back to asking. To end the mode in open tasks, he writes `skipApprovalsEnabled` as `false`. The mode can put organizational data at risk.